# Worked example: `enterprise`, `hosting` and scope overlap in MCP groups

When someone asked for a new group space in the Model Context Protocol (MCP) community, the reason it needed to exist was not always obvious. SEP-1302 (created 2025-08-05, status Final), the proposal that formalized Working Groups and Interest Groups in MCP governance, illustrated the difficulty with a real case.

**The request.** Community members wanted an `enterprise` group. They shared interests and wanted a sub-community, though they had no specific deliverables yet.

**The doubt.** At times the stated motivation for `enterprise` sounded as if it might be just another flavor of `hosting`.

**The resolution.** A distinction was eventually agreed that made it clear one group was not a direct subset of the other.

**The process that followed.** Concern about boundaries like this one led to questions in the group creation templates, for example "flag potential overlap with other IG's", where IG stands for Interest Group. The intent was to keep groups clearly separated and to let community moderators and maintainers centralize the decision about the right layers of abstraction. Overlap was also why SEP-1302 declined a free-for-all creation process: it would quickly have fragmented conversation and collaboration.

**Where the two groups landed.** In the suggested migration path for the Community Working Groups, `enterprise` and `hosting` stayed separate. Each was to become an Interest Group, a discussion group that defines problems, and each was to be asked for a proposal to start. The `ui` group was also listed as an Interest Group. Two others were listed as Working Groups, which produce deliverables: `model-awareness`, again with a proposal requested to start, and `search-tools` (tool-filtering).

This plan records the design as accepted; SEP-1302 does not reflect later changes.